A developer or organization may want meeting data and AI-generated insights to appear directly inside internal tools, workflows and applications. Where that material comes from MeetGeek.ai, an assistant that records, transcribes and analyzes meetings, the Claude marketplace lists a server aimed at this kind of integration. That server is the MeetGeek MCP Server, and developers and organizations are the audience its listing names.